Clicking "Link your Claude organization" in a product sends the click from the customer's browser to the product's back end. The back end answers by redirecting the browser to Claude's approval page on `auth.claude.com`. There, a person with the Admin or Billing role in the customer's organization signs in and approves the OAuth app; anyone without either role can't. Then `auth.claude.com` redirects the browser back with a one-time code, and the browser delivers it to the back end. These steps start Linked billing in Claude Platform OAuth (beta).